**Q: I always mix up the FDA's colored books. In the clinical-trial-protocol skill, the Purple Book is where Claude looks up the reference drug for a generic, isn't it?**

A: That's the Orange Book. The clinical-trial-protocol skill in Anthropic's anthropics/healthcare repository lists the Orange Book, under the ANDA pathway, for finding the Reference Listed Drug (RLD) for generics. The Purple Book appears under the BLA (Biologics License Application) pathway and is used for biologics and biosimilars. Two more resources sit in the table's Databases category: Drugs@FDA, for approved drugs, labels and reviews, and the NDC Directory, for drug codes. All four belong to the drug/biologics resource table in Step 2.2 of the skill's research reference.